**`Esc` and `Ctrl+[` in Claude Code's vim editor mode**

`Esc` and `Ctrl+[` both enter NORMAL mode in Claude Code's vim editor mode, the vim-style editing enabled through `/config` → Editor mode. They work from INSERT mode and from VISUAL mode. One version condition applies to the second shortcut: in terminals that use the Kitty keyboard protocol, `Ctrl+[` requires Claude Code v2.1.242 or later.